**Base URL and headers of the Asana REST API**

`https://app.asana.com/api/1.0` is the root of every Asana REST API endpoint, according to the reference in the asana-api skill (asana plugin, anthropics/claude-tag-plugins). Each request carries two headers, and a write request adds a third:

```
Authorization: Bearer ${ASANA_TOKEN}
Accept: application/json
Content-Type: application/json
```

The `Content-Type` line is the one that writes add. Within this skill, the runtime injects the value of the token, so a placeholder is fine.